Daloopa is a connector that appears on the Claude marketplace at claude.com. A connector of this kind is something a user adds to Claude, and the Daloopa listing carries an "Add to Claude" button for that step. The listing sums up what Daloopa brings in one line: "Financial fundamental data and KPIs with hyperlinks." KPIs are key performance indicators, and the hyperlinks point to the documents behind the data.